Ten days after winding down an in-house Claude pilot, a ferry company signs with a passenger-information vendor. It offers the pilot's Google Cloud project, where its old buckets sat, as the home for new ones.

Both the pilot and the vendor's product use Enterprise Frontier Safeguards (EFS), a beta feature (Preview on Google Cloud) that keeps retained prompts and responses in Cloud Storage. The vendor runs it on Claude Models on Google Cloud (Google managed), and buckets it sets on a customer's user profile count as the vendor's.

A project can hold EFS buckets for only one organization. If a different organization has had EFS buckets in the project within the last 33 days, the end customer uses a separate project. The ferry company's own organization counts as a different one, just as another platform's would. At ten days, the vendor asks for a separate project.